**Hi, I'm new to GitHub Actions. I have a Claude Code OAuth token but no Anthropic API key. Can I still use the Claude Code Base Action?**

You can. The Claude Code Base Action (`anthropics/claude-code-base-action`) accepts two kinds of static credential. The `anthropic_api_key` input takes an Anthropic API key for authenticating directly with the Anthropic API. The `claude_code_oauth_token` input takes a Claude Code OAuth token and serves as an alternative to that key.

In your case, store the token as a GitHub secret and reference it in the step:

```yaml
- name: Run Claude Code with OAuth token
  uses: anthropics/claude-code-base-action@beta
  with:
    prompt: "Update dependencies"
    claude_args: '--allowedTools "Bash(git:*),Read,Glob,Grep"'
    claude_code_oauth_token: ${{ secrets.CLAUDE_CODE_OAUTH_TOKEN }}
```